`Cannot add marketplace "<name>": Claude Code cannot install plugins from a marketplace with this name` means the `name` in the marketplace's `marketplace.json` is not valid as the part after `@` in a plugin id like `my-plugin@my-marketplace`. Claude Code refuses the add and registers nothing. The name `_internal` triggers it because it starts with `_`; versions before v2.1.295 reported that add as successful. If you own the marketplace, edit `name`, for example to `internal-tools`, and add it again. Otherwise ask the owner to rename it.